**Reading or removing one external key config**

Looking up one specific external key config in the Claude API takes the config's ID and a `GET` request, which returns that config from the caller's organization:

```
GET /v1/organizations/external_keys/{external_key_id}
```

Removing a config uses the `DELETE` method on that same address:

```
DELETE /v1/organizations/external_keys/{external_key_id}
```

In the Claude API beta reference, the lookup goes by the name Get External Key, and the removal is listed as Delete External Key.